Making Claude reachable in Slack channels alone, with direct messages closed, is a change reserved for an Owner of the Claude organization. A Claude Tag admin can't make it. The Owner opens the Claude Tag settings at `claude.ai/admin-settings/claude-tag`, finds the **Direct messages** row, selects **Edit**, and turns off the toggle named **Allow direct messages**.